Payhawk, the spend management company with a plugin in the Claude marketplace, is headquartered in London. It has offices across Europe and the US. According to its Claude marketplace listing, Payhawk serves mid-market and enterprise companies, and those customers are in 33 countries.